**A streamed tool call is cut short by a refusal**

A stream is delivering a tool call when the model refuses. The turn can still fall back, provided the Claude API request uses server-side fallback and enables the Resumable Messages beta. The client's stream handler has to drop whatever block ended unfinished and expect the `fallback` block to occupy that block's `index`. The marker that identifies a block to drop is `incomplete: true`, present when the block closes.